**Do I pass the key's ID as a query string or in a JSON body when deleting an external key? Any length limit?**

Neither. The Claude API's Delete External Key endpoint (beta organization API) takes the ID as a path parameter named `external_key_id`, so it becomes the last segment of the URL: `DELETE /v1/organizations/external_keys/{external_key_id}`. The value is a string holding the ID of the External Key, and its maximum length is 2048. It is the endpoint's only path parameter.

An ID looks like `ekey_01AbCdEfGhIjKlMnOpQrStUv`, which gives a request path such as `/v1/organizations/external_keys/ekey_01AbCdEfGhIjKlMnOpQrStUv`. Deletion is refused while any workspace still references that config, even when the ID itself is valid.